Seat counts and logins do not reveal whether an organization's people are actually getting good at using AI, according to Anthropic. The gap matters once AI has been rolled out and leadership asks if it is working, because usage numbers taken alone do not capture AI Fluency. That argument is the premise of the Anthropic webinar titled "Measuring AI Fluency at Your Organization," which was set for October 13, 2026.